**What makes a new channel show up in Claude Tag if nobody is allowed to set one up? We have read-only mode on.**

The refusal covers one route: setting a channel up in claude.ai's administrative settings. Three allowed actions can still set a channel up as a side effect:

1. Someone uses Claude in the channel for the first time.
2. Someone saves an allowed setting on the channel.
3. Someone adds Claude to the channel in Slack, unless Claude is off there. (Slack Connect channels, shared with another organization, can be set up even where Claude is off if Claude can't confirm that a full member of your organization added it.)

The channel then appears in the channel list of the Claude Tag API (beta, Claude Enterprise organizations only).